**Log warning `client requests are open` in Claude apps gateway**

A warning containing `client requests are open` tells you that a Claude apps gateway replica has more requests open than it sends upstream at once, so the extra requests wait inside the gateway. At peak load, developers notice responses that are slow to start or appear to hang, or they get a 502 `all upstreams failed` although the upstream is healthy. You can add replicas or raise the concurrent upstream request limit on each replica.